# Vetting a third-party framework for preserved thinking

Adopting an agent framework or hosted gateway puts someone else's code between you and the Claude API. Preserved thinking makes that matter: a replayed `thinking` block is checked against the conversation before it, and anything the middle layer rewrites while forwarding is a history edit that you cannot see or fix. Ask these questions before you commit.

**1. What passes through untouched?** Your `anthropic-beta` values, such as `thinking-binding-controls-2026-08-01`, and `thinking.block_binding` should be forwarded unchanged.

**2. Does the options schema accept keys it does not know?** A schema that rejects unknown keys stops you from choosing `prefix_mismatch_behavior: "drop_block"`, the beta setting that drops a failing block so the request succeeds.

**3. Do I get `input_transformations` back?** That response field is the contract for reporting dropped blocks. A framework that surfaces only the diagnosis header is insufficient: the header is unpublished and best-effort, and it can be missing when a drop has happened.

**4. What happens on the preserved-thinking 400?** The error should not be hidden. If the framework catches it, strips thinking and retries on your behalf, it should log that it did so.

**Verifying the answers.** Record real traffic and replay it against the check, under two conditions:

- Capture at the HTTP layer. A capture rebuilt from ORM or domain objects hides the re-serialization that the check catches.
- Replay with a key from the organization that produced the capture. A sample conversation from the vendor's organization still gets its blocks dropped under your key, but the drop is not diagnosed and tells you nothing about your harness.